A union organizer worries that a chat tool giving private advice to one person at a time might pull workers away from acting together. Alistair Stephenson, Chief Strategy and Impact Officer of the National Domestic Workers Alliance (NDWA), described a different aim for Ask Aya, NDWA's AI support tool built on Claude for nannies, cleaners, and home care workers. He told Anthropic: "The future of Ask Aya is both individual and collective: helping one worker in one hard moment, and helping the workforce as a whole build more power." The individual side is support for a worker who is alone, unsure, or afraid to ask someone else. The collective side, in Stephenson's account, includes understanding patterns across the workforce, done safely and responsibly, to strengthen NDWA's campaigns and policy work.